Four tools power a recipe-scaling feature in a bakery app: one fetches the recipe, one converts units, one checks pantry stock and one writes the shopping list. Every request calls all four. After reading that large agents load tools on demand to save context, the developer wonders whether to hide these until Claude asks for them.

Standard tool calling on the Claude API is the better fit here. It outranks the tool search tool, which has Claude search a catalog and load only matching definitions, in any of three cases:

- There are fewer than 10 tools.
- Every tool is used in every request.
- The tool definitions are small, at less than 100 tokens total.

The bakery app matches the first two. The developer lists the four definitions in `tools`, leaves out `defer_loading` and adds no search tool. Reaching 10 or more tools would be a reason to reconsider.